**Decision guide: showing an interface in an html-plan page**

The html-plan plugin offers several ways to show what a user would see. These questions, drawn from its blocks reference, lead to the right one.

**Does the UI already exist?** If it does, use a screenshot: `doc-shot src="before.png"` works like a mock but displays an image. If the UI does not exist yet, use `doc-mock`, which shows real HTML from a `<template>` inside a frame.

**Is the output text?** A CLI, a log or a generated file is shown as a `doc-mock` with `frame="terminal"`, or as a `doc-code` of the output. The terminal frame is a dark mono surface with the helpers `<b>` and `.dim .g .r .y .b .m .o .inv .box`. Keep it to `w` ≤ 480, which is about 55 columns.

**How much of the screen is needed?** Draw the smallest region that makes the point, such as one card, one menu or one row. Set `frame="none"` and keep `w` ≤ 480, and the mock stays readable on a phone. A full window serves as an overview only, and the `thumbnail` attribute says that the full window is intended.

**Which frame and attributes apply?**

| Attribute | Effect |
|---|---|
| `frame` | One of `none`, `browser`, `phone`, `desktop`, `terminal` |
| `w` | The design width; the mock renders at it in a shadow root and scales down to the column |
| `h` | Clips the height |
| `url`, `title` | Fill the chrome |
| `label` | Sits above the mock |
| `caption` | Sits below the mock |

**Do several mocks show one app?** They share CSS through one page-level `<style data-mock-shared>…</style>`.